**The VM image for a Claude Code self-hosted runner**

The VM image is built first when you run a Claude Code self-hosted runner as a systemd unit behind the self-hosted Agent Proxy (public beta). It holds:

- the `claude` user and `/workspace`
- the runner egress rule, which limits what the runner can reach, with its unit enabled and its kernel settings
- Claude Code
- the Agent Proxy's certificate authorities (CAs)
- the SSH setting that denies the runner's user
- the runner unit

To update Claude Code on these runners, rebuild the image. The remaining setup happens at each VM's first boot.